A quantitative developer named Sanjay works from the command line all day. He wants finance agents and skills in his coding tool and needs to know which command comes first.

In Claude Code, he starts by adding the Claude for Financial Services marketplace. He then installs `financial-analysis`, which carries the core skills and connectors and which the README marks "install first." Named agents and vertical skill bundles follow, all with the same `@claude-for-financial-services` suffix.

```bash
claude plugin marketplace add anthropics/financial-services
claude plugin install financial-analysis@claude-for-financial-services

# Named agents
claude plugin install pitch-agent@claude-for-financial-services
claude plugin install gl-reconciler@claude-for-financial-services
claude plugin install market-researcher@claude-for-financial-services

# Vertical skill bundles
claude plugin install investment-banking@claude-for-financial-services
claude plugin install equity-research@claude-for-financial-services
```

The names differ between steps: the marketplace command uses the repository path `anthropics/financial-services`, while the install commands use the suffix. Sanjay picks only the named agents he wants.